**Every turn and `/compact` fail after a web search refusal**

On Claude Code v2.1.281 or earlier, hosted web search blocks that the API refused to decrypt stayed in the conversation, so later turns and `/compact` all failed the same way. Updating with `claude update` and resuming the session is the remedy. Starting with v2.1.282, Claude Code omits the search calls, their results and the citations, tries once more, and proceeds with no visible error. This recovery covers the `encrypted_content`, `encrypted_index` and `Failed to decrypt web search result content` wordings, but not the `encrypted_stdout` one.